The scArches reference in the scvi-tools skill of Anthropic's bio-research plugin marks one data-preparation step as "CRITICAL": matching the query's genes to those of the reference model. It reads gene names from `reference_model.adata.var_names` and `adata_query.var_names`, checks their overlap with `.intersection()`, and subsets the query to the reference genes. According to the reference, missing genes are filled with zeros automatically by `prepare_query_anndata`.

```python
reference_genes = reference_model.adata.var_names
query_genes = adata_query.var_names

common_genes = reference_genes.intersection(query_genes)

adata_query = adata_query[:, reference_genes].copy()
```